# Self-check: session lifetime and reply records in self-hosted Claude Managed Agents

These exercises cover self-hosted Claude Managed Agents, where you run the server and its database. A model reply record is the entry that the server keeps for each reply so that an administrator can find the session and people behind it.

**1. A session was archived a year ago and never touched again. Is its history still in the database?**
Yes. Age never causes the server to delete a session, archived or not. It remains until you delete it.

**2. An API delete is sent while the session is running. Must it succeed?**
No. The server can refuse it.

**3. After a successful delete, what is gone and what can remain?**
The session and its history leave the database. The server retains the session's ID. Database backups, exported logs and traces, and anything that the agent wrote to a memory store are untouched. On Kubernetes, the `/workspace` volume can also remain.

**4. With default settings, a session gets a reply and is deleted 10 days later. Does the reply's record still exist?**
Yes. Records are kept for 45 days by default, regardless of the delete. A record has IDs and no conversation content. With single sign-on it also has people's identifiers, possibly email addresses.

**5. What does setting `store.model_request_retention_days` to `0` do?**
It stops the records and permanently removes existing ones from the database, usually within 2 hours of the last restart. Copies in backups persist, and the server loses the ability to find the session behind a reply.

**6. Order these steps: restart, set the value, upgrade.**
Upgrade every server to the latest release, set the value, then restart the servers. An earlier release fails to start with this setting.